**Q: I can't find `content_too_large` or `url_sources` for the web fetch tool in my installed Anthropic TypeScript SDK. Which versions have them?**

They were added five days apart. Version 0.125.0 (2026-09-10) added `content_too_large` as an error code for the `web_fetch` tool. Version 0.126.0 (2026-09-15) added `url_sources` to the web fetch tool.

An installation older than 0.125.0 predates both additions. On 0.125.0 you have the error code but not `url_sources`. Upgrading to 0.126.0 or later brings you past both changes, so that is the minimum version when your code refers to both names.